**Reaching a recording's resources on the Zoom MCP server**

Fetching recording resources with `get_recording_resource` needs a meeting UUID or a recording ID in `meetingId`. The step before it is discovery: a `recordings_list` call with `userId: "me"` bounded by `from` and `to` dates, followed by picking one recording target. This sequence appears in the Zoom plugin's `zoom-mcp` skill, in Anthropic's knowledge-work-plugins repository, under the heading "List recordings, then retrieve recording resources".

```text
recordings_list
  userId: "me"
  from: "2026-03-01"
  to: "2026-03-06"
→ choose a recording target
→ get_recording_resource  meetingId: "MEETING_UUID_OR_RECORDING_ID"
```